**Logging names without tool inputs in Claude Code telemetry**

To see which MCP, skill and plugin names show up in Claude Code's OpenTelemetry data while leaving tool inputs out, there is a dedicated switch. It writes those names into the tool events as well as the `skill_activated` and `plugin_loaded` events. The switch is `OTEL_LOG_TOOL_NAMES`, introduced with version 2.1.352 on December 17, 2026.